`checkout` tells Claude Managed Agents (beta) which branch or commit of a mounted repository to check out in the session. It belongs to the `github_repository` resource and is optional. A branch is written as `{"type": "branch", "name": "main"}` and a commit as `{"type": "commit", "sha": "..."}`. With no `checkout` value, the repository's default branch is used. In Python:

```python
{
    "type": "github_repository",
    "url": "https://github.com/org/repo",
    "checkout": {"type": "branch", "name": "main"},
    "authorization_token": "ghp_your_github_token",
}
```